`created_at` and `updated_at` are read-only String attributes on each item of the `anthropic_rbac_roles` data source in the Anthropic Terraform provider. Both hold RFC 3339 datetime strings. The first indicates when the RBAC (role-based access control) Role was created, and the second indicates when that role was last updated.

```hcl
data "anthropic_rbac_roles" "all" {}

output "created" {
  value = { for r in data.anthropic_rbac_roles.all.items : r.id => r.created_at }
}
```